A QA engineer sees ticket numbers scroll past in Claude Code all day. For each one he selects the number, opens the tracker in a browser, and pastes it into the search box. The setting `footerLinksRegexes` saves him the trip: it makes issue or review IDs in output into clickable links below the input box.

His first idea is to put the key in the repository, but its scope doesn't allow that. `footerLinksRegexes` can go only in user or managed settings. He can add it to his own `~/.claude/settings.json`, or his company can include it in the managed settings it deploys. The project file `.claude/settings.json` and the local file `.claude/settings.local.json` are outside its scope.